**My lead agent spawns helpers, and the team does very careful work, but it takes ages to answer. Is there example code for getting a Claude agent team to hurry up?**

Yes. The Claude Cookbook recipe "Multi-agent teams under latency pressure and budgets", published September 18, 2026, is Python starter code for this case. It sets up a lead agent that spawns helper agents to work on parts of a task in parallel. Such a team, left alone, optimizes for thoroughness over speed, because nothing in any agent's context says how long the person asking has waited or is willing to wait. The recipe supplies that information through a shared clock and then adds urgency. It defaults to `claude-fable-5-1` and has not been fully tested on Claude Opus 5 and earlier models.